**Finding the right field for each streamed increment**

In a stream from the beta Claude Messages API, the field that holds new content depends on the kind of increment. The string `partial_json` belongs to `input_json_delta`, `text` to `text_delta`, and `citation` to `citations_delta`. Both `thinking` and `estimated_tokens` arrive in `thinking_delta`. The nullable strings `content` and `encrypted_content` mark a `compaction_delta`. A sixth variant is the signature delta, `BetaSignatureDelta`. All of these appear as the `delta` object inside a `content_block_delta` event.